The MCP Apps protocol is a dialect of the Model Context Protocol (MCP) that an MCP App, an interactive HTML interface rendered in a chat, uses to communicate with its host application. Like the core protocol, it is built on JSON-RPC. Its transport is postMessage instead of stdio or HTTP. Some of its messages are shared with regular MCP, such as `tools/call`, while others are specific to apps, such as `ui/initialize`.